**Q: Our team treats agent configs like rows in a database and edits them in place. Is a Claude Managed Agents agent mutable in that way?**

No. The agent object in Claude Managed Agents, which holds the model, system prompt and tools, is immutable per version. Once a version exists, its contents stay as they are. An update that changes the agent produces a new version and leaves the existing one unmodified.

In the Anthropic Go SDK you see this in the version number: `client.Beta.Agents.Update` returns an agent whose `Version` field holds the new number. When a session needs one specific version, `client.Beta.Sessions.New` accepts the `OfBetaManagedAgentsAgent` variant of `Agent` with an `ID` and a `Version`. Go SDK 2.16.0 and earlier name that field `OfBetaManagedAgentsAgents`.